Imagine a team with one Claude API key per project that wants usage and spending split out key by key. Starting December 4, 2024, grouping by API key on the Usage and Cost pages of the Developer Console provided that view. For a list of keys that could be sorted on any column, the team had the API keys page, which added columns named **Last used at** and **Cost** on that date.